**Connecting over SSH to the same machine that runs Claude Desktop**

On a device where `allowedWorkspaceFolders` limits the workspace folders, an SSH remote session can't target that same device. This covers `localhost` and `127.0.0.1`, and it also covers a tunnel or port forward whose end is on the device. To keep working, pick another host or start a local session, which is possible only if `disableDesktopLocalSessions` hasn't disabled those. The error for this case is "SSH to this device isn't available".